Whether your organization needs setup work to read records of Anthropic staff access depends on the state of its Compliance API. If the API is on, your present Compliance Access Key and Activity Feed are enough: there is no extra endpoint or credential, and your audit, export and SIEM integrations still apply. If it is off, switch it on and create a key. The records in question are the `anthropic_access` activities of Access Transparency on Claude Platform.